**Messages and Threads in Claude's Gmail Connector: A Comparison**

Many tools in the Gmail connector for Claude, found in the Claude marketplace on claude.com, come in pairs. One member of each pair carries "message" in its name and the other carries "thread". A message is a single email, and a thread is the whole conversation to which messages belong.

| Kind of action | Message tool | Thread tool |
|---|---|---|
| Reading | `get_message` | `get_thread` |
| Adding a label | `label_message` | `label_thread` |
| Removing a label | `unlabel_message` | `unlabel_thread` |
| Applying a sensitive label | `apply_sensitive_message_label` | `apply_sensitive_thread_label` |
| Marking as spam | `mark_message_spam` | `mark_thread_spam` |
| Moving to trash | `trash_message` | `trash_thread` |

Several related tools fall outside this table. For finding mail, the connector provides `search_threads`, which sits alongside the two reading tools in the first row. Among the spam tools there is also `unmark_message_spam`, whose name is the reverse of `mark_message_spam`.

Other tools are named for labels and filters themselves, with neither "message" nor "thread" in the name. The connector manages labels with `create_label`, `delete_label` and `list_labels`, and it handles filters with `create_filter` and `list_filters`.

The naming pattern helps in telling similar tools apart. The opening verb, such as get, label, unlabel, apply, mark or trash, identifies the action. The word "message" or "thread" identifies what the action is aimed at. On that reading, `trash_thread` and `trash_message` differ in scope, one naming a conversation and the other a single email, and the same contrast separates `label_thread` from `label_message`.